Where Claude Code kept API keys changed for Mac users on April 2, 2025. Only Macs were covered, and users on other operating systems were outside the scope of the change. Starting with Claude Code version 0.2.30, API keys on a Mac were stored in the macOS Keychain.